**Supported models for Managed Agents session operations**

Session operations in Claude Managed Agents (beta), which retrieve, list, update, archive and delete sessions, support twenty model IDs.

- Fable: `claude-fable-5-2`, `claude-fable-5-1`, `claude-fable-5`
- Mythos: `claude-mythos-5-2`, `claude-mythos-5-1`, `claude-mythos-5`, `claude-mythos-preview`
- Opus: `claude-opus-5-6`, `claude-opus-5-5`, `claude-opus-5`, `claude-opus-4-8`, `claude-opus-4-7`, `claude-opus-4-6`, `claude-opus-4-5-20251101`
- Sonnet: `claude-sonnet-5-6`, `claude-sonnet-5-5`, `claude-sonnet-5`, `claude-sonnet-4-6`
- Haiku: `claude-haiku-5-5`, `claude-haiku-4-5-20251001`